One side sends and the other side looks. Before a company on Claude Platform moves live requests onto a workspace linked to a customer with their own bucket, it runs test requests through that workspace under the customer's user profile ID. The customer watches Amazon S3 or Google Cloud Storage for the resulting objects, allowing for a delay before they show up. Together these two actions make up the verify step of Enterprise Frontier Safeguards setup.